**Claude apps gateway model list in Claude Code 2.1.332**

The Claude apps gateway has a built-in model list, and Claude Code 2.1.332 changed its second entry: Sonnet 5.5 replaced Sonnet 4.5 in that position. The change also affected which model Claude Desktop opens with. Where a policy allows no Opus 4.6, Claude Desktop starts on Sonnet 5.5.